# Worked example: paging through model-family limits on Claude Platform on AWS

An engineer on Claude Platform on AWS wants the rate limits for model families only, two entries at a time, from `GET /v1/organizations/rate_limits` (beta organization API).

Requests on this platform are signed with SigV4. The engineer adds two query parameters. `group_type=model_group` picks one of the six accepted types; the other five are `"batch"`, `"files"`, `"skills"`, `"token_count"` and `"web_search"`. `limit=2` sets the maximum page size, which may be anything from `1` to `1000`.

```bash
curl "https://aws-external-anthropic.$AWS_REGION.api.aws/v1/organizations/rate_limits?group_type=model_group&limit=2" \
    -H 'anthropic-version: 2026-10-21' \
    --aws-sigv4 "aws:amz:$AWS_REGION:aws-external-anthropic" \
    --user "$AWS_ACCESS_KEY_ID:$AWS_SECRET_ACCESS_KEY" \
    -H "x-amz-security-token: $AWS_SESSION_TOKEN" \
    -H "anthropic-workspace-id: $ANTHROPIC_AWS_WORKSPACE_ID"
```

Suppose three entries match. The first response holds two of them, and `next_page` contains a string. That string is an opaque cursor, so the engineer stores it unchanged in `$CURSOR` and returns it as `page`:

```bash
curl "https://aws-external-anthropic.$AWS_REGION.api.aws/v1/organizations/rate_limits?group_type=model_group&limit=2&page=$CURSOR" \
    -H 'anthropic-version: 2026-10-21' \
    --aws-sigv4 "aws:amz:$AWS_REGION:aws-external-anthropic" \
    --user "$AWS_ACCESS_KEY_ID:$AWS_SECRET_ACCESS_KEY" \
    -H "x-amz-security-token: $AWS_SESSION_TOKEN" \
    -H "anthropic-workspace-id: $ANTHROPIC_AWS_WORKSPACE_ID"
```

The second response holds the third entry, and its `next_page` is `null` because nothing remains. Had the engineer left `limit` out of the first request, all three entries would have arrived in one page with `next_page` already `null`.